A group cap in Claude Enterprise is a per-member spend limit that every member of a group inherits. It is not a pooled budget shared by the group, and it doesn't necessarily scale with headcount. The question it answers is "how much does one member of this group typically need?" Group caps are the way to manage spend at scale: an administrator sizes the cap to the group's typical usage, and membership handles the assignment, so caps aren't set one member at a time.